Input tokens under threshold compaction (beta) on the Claude API don't include everything you keep for a running async tool call. You must retain the original messages before the `compaction` block, but if the block has a summary, only that call and its latest result among them count toward input tokens. Claude still receives both. The call accepts its later results as usual, whether or not the block contains a summary.